Shutting down a Zoom Contact Center integration means ending the flow and then freeing what it holds. Three things are listed for this: `endChat` or `endVideo`, `logout`/`logoff`, and uninitialize/release. They make up the last of seven lifecycle steps and come after the handling of engagement state changes. The Zoom plugin in anthropics/knowledge-work-plugins states this in its reference skill `build-zoom-contact-center-app`.